**Troubleshooting: Claude API requests are being blocked by rate limits**

*Symptom.* An application's requests to the Claude API are blocked, and the team suspects a rate limit but doesn't know which one.

*Where to look.* Open the Usage page in the Claude Console at platform.claude.com/usage, which is visible to the Developer, Billing, and Admin roles.

*Step 1: confirm the cause.* The Usage page lets you review requests that were blocked because they hit rate limits. Check that the blocked requests show up there.

*Step 2: pick the model.* Go to the separate rate limit use section of the page. It reports per model, so use the dropdown in the section's upper left corner to choose the model that the application calls. The section compares tokens per minute with two limits: ITPM (input tokens per minute) and OTPM (output tokens per minute).

*Step 3: read the input chart.* "Rate Limit Use + Caching - Input Tokens" plots the hourly maximum of uncached input tokens per minute next to the current ITPM rate limit. It also shows the cache rate, meaning the percentage of input tokens read from the cache.

*Step 4: read the output chart.* "Rate Limit Use - Output Tokens" plots the hourly maximum of output tokens per minute next to the current OTPM rate limit.

*What to conclude.* Compare each hourly maximum with its limit. These visualizations can show when the organization reaches peak use, which specific rate limit needs to be increased, and how the caching rate could be raised.